"While that runs, draft the release note." A follow-up like this can reach an agent before an open custom tool call has its result, provided the Claude Managed Agents (beta) session uses async tools. In Python, with `client = Anthropic()` and the session's ID in `session_id`, the text is wrapped in a text block and sent as an event:

```python
client.beta.sessions.events.send(
    session_id,
    events=[
        {
            "type": "user.message",
            "content": [{"type": "text", "text": "While that runs, draft the release note."}],
        }
    ],
)
```

The event type for this, and for a first request too, is `user.message`.